An upgrade to version 5 Claude models is on the roadmap for a patent-search assistant. Some law-firm clients have their safety data stored in a bucket they hold, and the developer needs an allowlist so those clients are routed only to models that work with that arrangement.

The arrangement is Enterprise Frontier Safeguards (EFS), offered to customers in beta by companies that Anthropic has approved. Ten version 5 models are supported:

```python
EFS_V5_MODELS = [
    "claude-fable-5", "claude-fable-5-1", "claude-fable-5-2",
    "claude-opus-5", "claude-opus-5-5", "claude-opus-5-6",
    "claude-sonnet-5", "claude-sonnet-5-5", "claude-sonnet-5-6",
    "claude-haiku-5-5",
]
```

The Python list above holds three Fable, three Opus and three Sonnet models, plus a single Haiku model, `claude-haiku-5-5`. Fable's numbering differs from the others: it runs `-5-1` and `-5-2`, while Opus and Sonnet use `-5-5` and `-5-6`.